# How Claude subscription plans connected to the API in October 2026

An organization's Claude plan determined which of these additions applied to it.

## Max, Ultra, and Team plans

On October 7, 2026, these three plans began including monthly API credits, which have to be claimed.

## Claude Enterprise organizations

An Enterprise organization with a Compliance API integration gained new data, all in beta. To extend an existing integration:

1. **Expect more chats.** On October 8, 2026, the chat endpoints began also returning chats from the unified Claude experience. The existing Compliance Access Key works for them.
2. **Handle Word downloads.** The same day, the Compliance API became able to download Claude Docs documents as Word files.
3. **Add the user preferences call.** On October 15, 2026, the API began returning text that each organization member had saved in two places: **Instructions for Claude** in claude.ai and **Global instructions** in Cowork. Use the existing Compliance Access Key with the `read:compliance_user_data` scope:

```
GET /v1/compliance/organizations/{org_uuid}/user_preferences
```

4. **Treat empty results with care.** On January 5, 2027, this endpoint started withholding saved instructions for some members who were part of a domain claim or who had started moving their personal account's data into an organization. Affected members appear to have no instructions, even if they save new ones later.

The two groups were announced separately. The monthly API credits named Max, Ultra, and Team plans, while the chat and user preferences betas named Claude Enterprise organizations.